**Q: I've always assumed that if I call the same MCP tool with identical arguments, the result comes back with the same schema. That's guaranteed, right?**

No. According to the charter of the Model Context Protocol (MCP) Core Primitives Working Group, dated 2026-11-11, client implementations have no stability guarantee for tool result types. The same tool given the same inputs can yield different result schemas from one call to the next, over time, and between different clients. Client code that depends on a fixed result schema is therefore relying on something MCP didn't promise as of that charter. The working group tracks the issue as "tool result stability," one of its three current focus problems alongside tool result shape and tool result audience.